**We create containers on demand and want each one reachable through its own ngrok endpoint. Which skill in the Claude ngrok plugin fits?**

Look at `provision-sandbox-access`, one of the six skills in the Ngrok Agent Skills plugin on the Claude marketplace. It gives every sandbox, container, device or tenant its own isolated ngrok endpoint. The endpoints are provisioned programmatically at runtime from a control plane, which suits containers that are created on demand. According to the plugin's listing, the skill covers the set of resources that goes with each workload, including a service user.